A sports-statistics site runs nightly bulk research with Claude and has opted into a beta for picking up interrupted work. When a job stops partway, the old handler resends only the partial answer through a live call.

The handler needs different steps for these requests. The jobs use the Message Batches API, which processes requests asynchronously, and they enable Resumable Messages, which are in beta. A result with `stop_reason: "pause_turn"` is a turn that did not complete. For a request with Resumable Messages enabled, the developer continues it in a later batch, sending the result's resumption token along with the paused content.

With Resumable Messages, a result of type `succeeded` can be a paused turn, so the handler should check for a pause. It should also resume promptly, because the resumption token can expire soon after the batch ends.